**Q: Why won't `BetaManagedAgentsAgentParams` import from the agents package? It has "Agent" in the name. (Claude Managed Agents, Java SDK.)**

Despite its name, it is a session class: it describes which agent a session references. Session classes come from `com.anthropic.models.beta.sessions`, and that group includes `SessionCreateParams`, `BetaManagedAgentsAgentParams` and `BetaManagedAgentsSessionAsyncToolsEnabledParams`. Classes used to define the agent itself come from `com.anthropic.models.beta.agents`: `AgentCreateParams`, `BetaManagedAgentsModel`, `BetaManagedAgentsAutoPolicy`, and the toolset and tool config params.

```java
import com.anthropic.models.beta.agents.AgentCreateParams;
import com.anthropic.models.beta.agents.BetaManagedAgentsAgentToolset20260401Params;
import com.anthropic.models.beta.agents.BetaManagedAgentsAutoPolicy;
import com.anthropic.models.beta.agents.BetaManagedAgentsModel;
import com.anthropic.models.beta.sessions.BetaManagedAgentsAgentParams;
import com.anthropic.models.beta.sessions.BetaManagedAgentsSessionAsyncToolsEnabledParams;
import com.anthropic.models.beta.sessions.SessionCreateParams;
```